Web, desktop, and mobile are the three places where a paying subscriber can reach Claude. Someone who wants to chat in a browser, on a desktop computer, and on a phone gets access to all three through a Claude paid plan. Calling Claude models from an application's own code is handled by another product, the Claude Console, and that API usage has its own billing.